On the laptop of a ski-resort chatbot's developer sits a saved login called `admin`, first created months ago against a local test proxy. Today she signs in to it again with `--base-url https://api.anthropic.com` to manage workspaces through Terraform, and assumes the flag has updated the address.

An existing `ant` profile keeps the base URL of its first login. So when the organization-level login for the beta Anthropic Terraform provider (`anthropics/anthropic`) on the Claude API lands in a profile that already exists, a second command sets the address explicitly:

```bash
ant auth login --profile admin --scope org:admin --base-url https://api.anthropic.com
ant profile set base_url https://api.anthropic.com --profile admin
```

The first command works only for an organization admin and makes `admin` the active profile. Separately, if `ANTHROPIC_BASE_URL` names a proxy or gateway, each Terraform command should begin with `env -u ANTHROPIC_BASE_URL`.